**List Slack Workspaces (Claude Tag, Claude API beta)**

List Slack Workspaces is the Claude Tag endpoint at `GET /v1/organizations/claude_tag/slack_workspaces`, part of the beta Claude API. It returns the Slack workspaces that the organization owns and has set up, ordered by `created_at` with the newest first. Two optional headers are accepted: `anthropic-version`, a string, and `anthropic-beta`, an array of beta values.

```bash
curl https://api.anthropic.com/v1/organizations/claude_tag/slack_workspaces \
    -H 'anthropic-version: 2026-10-21' \
    -H 'anthropic-beta: experimental-claude-tag-2026-10-21' \
    -H "Authorization: Bearer $ANTHROPIC_API_KEY"
```